How does PHP code get a string like `"rate_limit_error"` out of a failed Claude API request so that it can compare it? With the Anthropic PHP SDK, the string sits one level below the exception's `type` property and is reached with nullsafe access. A comparison needs a default branch, since error types beyond the two shown here exist:

```php
function describe(\Anthropic\Core\Exceptions\APIStatusException $e): string
{
    return match ($e->type?->value) {
        'rate_limit_error' => 'rate limited',
        'overloaded_error' => 'overloaded',
        default => 'other error',
    };
}
```

The expression to remember is `$e->type?->value` on an `APIStatusException`.